A product counsel remembers that a colleague looked at this same vendor last quarter, but not what was concluded. He wants the new contract review to build on that work. The dpa-review skill in the privacy-legal plugin (anthropics/claude-for-legal) tells Claude to check first. Before reviewing a Data Processing Agreement (DPA), Claude reads the `## Outputs` section of `~/.claude/plugins/config/claude-for-legal/privacy-legal/CLAUDE.md` to find the outputs folder, then scans it for prior work on the same counterparty or processing activity. It looks for three things: `use-case-triage` results, whose risk rating and conditions the review should honor or explicitly depart from; `pia-generation` outputs (privacy impact assessments), which may flag risk mitigations the DPA needs to implement; and earlier `dpa-review` outputs for that counterparty.